A new hire on a podcast-transcription product has just installed the Anthropic CLI, `ant`, which exposes Claude API resources as shell subcommands. He doesn't know what he can manage with it, and he has been guessing option names and messaging teammates when the guesses fail. The tool can answer both questions itself.

Running `ant --help` lists the resources. Once he has picked a subcommand, appending `--help` to it shows the flags that it accepts:

```sh
ant --help
ant messages create --help
ant beta:agents retrieve --help
```

The first line shows what resources exist. The second prints the flags for creating a message, and the third prints those for retrieving an agent, which is a beta resource under the `beta:` prefix. The same suffix works on any `ant` subcommand.